Checking the emails that an app sends when someone signs up, asks for a login code, receives a magic link or resets a password calls for an inbox to receive them. Test inboxes for these four types of email are what one Claude marketplace plugin supplies, and that plugin is named Proxy Mail QA.